A change-management lead has approval to give a new AI tool to the whole company and needs a plan so it does not sit unused. Steve Klementowski, VP of AI at Cyera, named two things behind the success of Cyera's Claude Cowork rollout. The first was investment in employee enablement: about 20 department-specific sessions, office hours twice a week, someone from the AI engineering and data side on call 24/7 to fix pressing issues, and a day-long livestream in which Joe Tustin showed Cowork's capabilities. The second was executive buy-in. Klementowski spoke at a few all-hands meetings about why Cyera was making the change and when it would happen, so that everyone was prepared.